A production app that already has a server can release with no Claude API key inside it by letting that server add the credential. Claude for Foundation Models (beta Swift package; iOS 27, macOS 27, visionOS 27 and watchOS 27 betas) calls this arrangement `.proxied`. You give it the server's address as `baseURL` and a header dictionary, attached to each request, that your server can check to authorize the caller. If the server checks nothing, the dictionary is empty:

```swift
ClaudeLanguageModel(
  name: .sonnet5,
  auth: .proxied(headers: [:]),
  baseURL: URL(string: "https://api.example.com/claude")!
)
```